**Q: One of our juniors only sees a handful of clients in Dext. Am I right that she'd be limited to those same clients when asking Claude through the Dext connector?**

Correct. The Claude marketplace listing for the Dext connector states that access follows a user's existing Dext permissions. Users only see the practices and clients they can already see in the Dext app. For your junior, a portfolio-wide question in Claude would draw on the clients visible to her in Dext, not on the firm's other clients. Within that scope the connector is also read-only, so it does not create, edit or delete records.